**Q:** Can I refresh the per-turn limits by sending a quick follow-up message while scripts are still working? We use Claude Managed Agents with async tools, and I've always treated one message as one turn.

**A:** A follow-up doesn't refresh them. With async tools (beta, header `managed-agents-2026-04-01`), a turn can span several messages. It lasts until no script is open, unless a stop ends it first.

Until the turn ends, any message that the agent reads continues that same turn, so the limits on a turn keep counting across messages. If you send three messages while one long script stays open and the agent reads them, all three belong to a single turn.